**`BASH_DEFAULT_BACKGROUND_TIMEOUT_MS`**

`BASH_DEFAULT_BACKGROUND_TIMEOUT_MS` is a Claude Code environment variable that lengthens the default time limit of background shell commands. It was added in version 2.1.336, released December 3, 2026, and it applies in Agent SDK sessions and cloud sessions. Its effect is limited to commands that run in the background, so the timeouts of foreground shell commands stay as they are.